**Who does the work between two memory turns?**

Your application does. After a request such as "Help me respond to this customer service ticket," `claude-opus-5-6` ends its reply with a `tool_use` block asking for an operation like `view /memories`. Three things then happen on your side: you run the operation, you wrap the output in a `tool_result` block, and you resend the conversation. Claude picks the task up from there. These steps are the standard tool-use loop, which the client-side memory tool (`memory_20250818`) on the Claude API follows.